Fresh-context verifier subagents are the preferred reviewers for long Claude Fable 5 runs. Each one is separate from the agent doing the building and begins without that agent's accumulated context. Compared with self-critique, in which the model reviews its own output, these verifiers tend to perform better. The advantage is a tendency and not a guarantee. In a long-run prompt, tell Claude Fable 5 explicitly to verify its work with subagents against the specification.